A retired carpenter named Dennis wants to sell birdhouses online, but admin screens and settings menus put him off. He asks his daughter whether there is a way to deal with a store by simply saying what he wants.

She shows him the Shopify plugin in the Claude marketplace. Its listing claims that Shopify for Claude makes starting, running and growing an online store "as easy as having a conversation." That phrase is the listing's own description of the product, and it spans three stages: starting a store, running it and growing it.

For Dennis, who has no store yet, the first stage applies. The listing describes it as using Shopify's AI store builder to describe what he sells, create the store, add products and sell online. He begins from the "Add to Claude" link at claude.com/marketplace/plugins/shopify.